A long system prompt that repeats across Claude API requests can be stored in the prompt cache. From Rust, using the beta `anthropic` crate, the prompt is sent as an array holding a text block, and the cache marker is set on that block. The block type is `TextBlockParam`, the marker is `CacheControl::ephemeral()`, and the array goes to the `system` setter on `MessageCreateParams`.

```rust
use anthropic::types::messages::{CacheControl, TextBlockParam};

let system = TextBlockParam::new(long_system_prompt).cache_control(CacheControl::ephemeral());
let params = params.system([system]);
```